When the AWS credentials that Claude Code uses for Amazon Bedrock stop working, Claude Code can renew them with a command you supply, for example `aws sso login`. The sequence has three steps: test the existing credentials against STS, run the command if the test fails, and read the updated credentials from the `.aws` directory. Credentials that pass the STS test leave the command unrun. You name the command in the `awsAuthRefresh` setting.